**Q: Is it true that a connector request we denied earlier can't simply be approved through the Claude platform API when nobody is waiting on it?**

Yes. The beta Connector Requests API reports this as the error `connector_request_denied`, with HTTP status 400. It means that the Connector Request was denied and no member is waiting on it, so it cannot be approved. The details type is `BetaConnectorRequestDeniedErrorDetails`, containing:

```
error_code: "connector_request_denied"
```

Two remedies exist. One is to enable the connector in claude.ai's settings. The other is to remove any Connector Request Block, which keeps members from asking for the connector, and then approve the request after a member asks again.